When an apply misbehaves and you need a full record of the traffic between Terraform and the API, turn on debug logs. Anthropic's Terraform provider (`anthropics/anthropic`) logs all of its requests and responses once `TF_LOG_PROVIDER` is set to `DEBUG`:

```bash
TF_LOG_PROVIDER=DEBUG terraform apply 2> provider.log
```

Don't pass the resulting log along unread, since a secret may appear in it, for instance inside an error message.